An aquarium's developer reaches the tank-sensor MCP server through an MCP tunnel and would like the monitoring agent to sign in as itself, with no secret to rotate.

That sign-in style is a workload authorization grant (`wag` credential), in beta in Claude Managed Agents, but its server URL can't point to an MCP tunnel. The sensor server needs an address that satisfies the rules for `mcp_server_url`:

* an `https` URL, as declared on the agent
* no more than 2,047 characters
* the default port
* a public ASCII hostname with no trailing dot
* no username or password in the URL

An address like `https://mcp.example.com/mcp` qualifies. The field is named `mcpServerUrl` in Java, `mcpServerURL` in PHP, `McpServerUrl` in C# and `MCPServerURL` in Go. It can't be edited later, so a new address means replacing the credential.